Before any resume is written, the Resume Generator demo for the Claude Agent SDK needs to know the named person's professional background. Finding that background on the web is where its process begins. In this demo from the anthropics/claude-agent-sdk-demos repository, the opening research step is carried out with `WebSearch`.